A second-shift supervisor is handed a write-up on why production and ERP numbers disagree. He has no data background and needs to know what to correct on the floor. The `data-consolidate` skill in Anthropic's Claude for Manufacturing plugin names him as the intended reader. Its instruction to Claude for the data quality report is "Write it for a plant person, not an engineer."

The test is practical: a quality manager or a supervisor has to read the report and know what to go fix, in their own vocabulary. The skill puts the failure case plainly: "If it reads like a diff, it has failed." In keeping with this, the report heads each mismatch class with a plain-language name and states what each finding means for the plant in one line.